Mei is a QA engineer whose company ships an MCP server. She has been writing ad hoc scripts to check that its notifications behave sensibly, but she has no shared yardstick telling her whether the behavior matches what the protocol expects.

What she is missing is conformance testing, and the MCP Tasks and Events Working Group has made it a goal. Its list of success criteria includes conformance test coverage for the new primitives. The group continues the development of Tasks, MCP's foundation for durable asynchronous execution, and defines how servers proactively notify clients of state changes. The test coverage is stated as a criterion the group must meet, not as something already delivered. To follow progress, Mei can attend the weekly 30-minute working session, whose schedule appears at meet.modelcontextprotocol.io.